Exported text from another AI provider isn't stored in Claude as one block. On the new memory experience, Claude pulls out the key information and saves it as separate memory entries that the person can check in the memory panel, with the update visible shortly after completion. Success isn't guaranteed, since memory imports remain experimental and under active development. The process begins when the person pastes the text into the import flow's text box and clicks "Add to memory".